A knitting-pattern site uses Claude to convert patterns between sizes. Its Python repository already has a pytest suite and a folder of sample patterns in plain text. The maintainer has postponed measuring quality for months, assuming it means adopting a testing framework for AI and rewriting every sample in a new format.

None of that is required. An eval is a set of inputs, a way to run the app against each, and a way to grade each output. The `/claude-api build-eval` workflow fits the eval to the existing codebase and counts mandating a format as a failure mode. There is no need for an eval framework, a restructured repository or a particular input schema.

The runner is usually a plain Python script, and it can be a CLI or a pytest suite. Here it joins the pytest suite and reads the text files where they are.